The last two parts of a Claude API preserved-thinking migration report are "Production setting, CI replay, alert" and "Next step / approvals needed". The first states what was set and where: the `"error"` or `"drop_block"` choice for invalidated `thinking` blocks, the CI replay of captured conversations, and the production alert. The second names a measurement budget, an eval prerequisite, or "no changes recommended". The report covers models with preserved thinking, such as Claude Mythos 5.2.